"Build trust over time" is one of the key takeaways for human-agent teams in the Claude Academy course "Building Effective Human-Agent Teams." It has two parts. First, the team grants an AI agent autonomy in proportion to the reliability that the agent has demonstrated. After that, the team expands the agent's autonomy deliberately.